Switching between stored and inherited values halfway through a paged list isn't allowed in the beta Claude Tag API (Claude Enterprise organizations only). All query parameters other than the cursor should stay fixed from page to page, and altering `include_inherited` produces `400`. The only thing to update is the cursor. Treat it as an opaque value that you never build or edit, take it from `next_page`, send it as `page`, and continue until the response shows `"next_page": null`.